**How much changes if I add progress updates to the tutorial's async tool loop?**

*I'd like Claude to see partial output while a long job runs.*

Two parts of Anthropic's tutorial program for the Claude Messages API need changes, since it sends no progress updates as written.

The first is the code that waits for and collects results, `take_finished` in the Python version. It handles only calls that finish, so extend it to notice new output from calls still running.

The second is `add_results`, the helper that stores results in `messages`. It has to distinguish a call's first running result from a later progress update, and `status` can't settle that because it's the same in both. Follow Anthropic's rules for what comes after a response that you leave out of the history. When the helper skips an update, keep that output and send no request.